DeepResearch Bench II results in Anthropic's measurements change when all 50 tasks of the subset are scored and a refused or stopped attempt counts as 0. Claude Sonnet 5.5 at `high` effort then scores 56.8% and Claude Opus 5.5 at `medium` scores 54.6%. Claude Fable 5.1 reaches 54.7% at `low`, 56.6% at `medium` and 57.0% at `high`. The measurable lead that Opus 5.5 and Fable 5.1 at `high` held over Sonnet 5.5 on the 44 fully graded tasks is gone on this basis.